A Video SDK App is the Zoom app type for using Realtime Media Streams (RTMS) with the Video SDK. The RTMS quickstart in the Zoom plugin for Claude has a developer create it at marketplace.zoom.us by clicking Develop → Build App and choosing Video SDK App. Two events are then added, `session.rtms_started` and `session.rtms_stopped`. Authentication uses the SDK Key and SDK Secret, not OAuth credentials.